A technical writer preparing a getting-started guide has to explain what people see before picking a project and how they switch without a mouse. The product follows the Canopy build plan, `prompts/canopy/BUILD_PLAN.md`, which specifies a JIRA-like app in Anthropic's archived repository anthropics/riv2025-long-horizon-coding-agent-demo.

With no project selected, the landing page is the home dashboard. It shows recent project cards (name, key, issue count), issues assigned to the user across all projects, a recent activity feed and quick stats (total issues, open, resolved this week). If no projects exist, a prominent "Create Project" call to action appears, and first-time users get a welcome message.

Switching happens in the header's project selector. This dropdown has a search input at the top to filter projects, lists recently viewed projects first, and supports navigation with the arrow keys and Enter.